**Q: Shared line appearance and shared line group are separate things in the Zoom Phone API, right? The names are confusingly close.**

Right, they are separate tags, and their sizes differ a lot. In the Zoom Phone API inventory of the partner-built Zoom plugin for Claude, the Shared Line Appearance tag has a single operation, which lists shared line appearances:

```
GET /phone/shared_line_appearances   listSharedLineAppearances
```

The Shared Line Group tag has 16 operations, all under `/phone/shared_line_groups`. They cover the groups themselves, their members, their phone numbers and their policies. Several of the group operation IDs abbreviate "shared line group" as SLG, as in `deleteAMemberSLG` and `assignPhoneNumbersSLG`.